**Q: When Claude looks something up in Stripe from a Claude Tag channel, it's using the Stripe login of whoever asked, right?**

A: No. With the Claude Tag Stripe connector, Claude connects to Stripe with its own credential, not a person's. An admin creates that credential in Stripe and enters it in the connect form under **Organization settings > Claude Tag > Claude's connectors**. The key to create for Claude is a Stripe restricted key with read-only resource permissions rather than the account's full secret key. This connector is also not a member's personal claude.ai connector, so the asker's own credential isn't the one Claude uses to reach Stripe.